**Claude Tag answers but ignores the channel's setup**

In a Slack channel spanning several workspaces, Claude Tag may reply without using the repositories, instructions, or memory configured for the channel or those workspaces, occasionally posting a thread notice about it. This is how Claude behaves when the workspaces all belong to the same Claude organization, a company's account for Claude: it runs on that organization's default access and settings alone. Two conditions come before any reply. An admin must not have turned Claude off for these channels, and the guest check takes precedence wherever guest access is restricted.